Two head counts on the **Analytics** page of the Claude government organization admin portal may disagree without either being wrong. One excludes people who only opened Claude Desktop, uses its own fixed periods, and covers a single kind of seat tier (Anthropic-managed or self-managed) at a time; that is **Active users**. The other includes members who only opened Claude Desktop; that is the **Members with usage** tile on the beta **Breakdown** tab.